**Briefing: Why Bluenote Chose Claude and Where It Uses It**

**Company.** Bluenote, a small company based in North America in the life sciences industry, builds AI agents with Claude on the Claude Platform. Its agents serve life sciences organizations in areas ranging from regulatory workflows and technical documentation to manufacturing and supply chain operations.

**Stated reason for the choice.** CEO and Founder Fatima Sabar said: "What brought us to Claude was deep alignment around reliable and responsible AI." She tied this to the industry's requirements, adding, "In life sciences, the bar is extremely high for accuracy, traceability, interpretability, and data provenance."

**Claude's place among other models.** Bluenote does not rely on one model for everything. It uses model orchestration, meaning that it runs several models and directs each task to one of them. CTO and Founder Katsuya Noguchi explained: "We support a suite of foundation models behind the scenes and use smart routing to pick the best model for each task." Within that arrangement, he said, "Claude is our default for high-stakes regulatory and compliance documentation." Claude is also Bluenote's default model for scientific, technical reports.

**The role of citations.** Anthropic's case study of Bluenote calls Claude's citation capabilities crucial for regulatory documentation. Noguchi gave the reason: with medical and technical documentation, quality control and audits depend on tracing content back to source data at a granular level. In his account, Claude allows Bluenote to give its clients high-quality, reliable outputs that can be traced back to sources.